Tenants in an apartment complex submit repair requests, and a tool built on the Claude API sorts them by trade. The property manager asks for a cheat sheet: when the tool stops with an error number, what should be checked first?

Four Claude API errors belong on that sheet, and none of them is retryable:

- **402 `billing_error`** points to a billing or payment problem.
- **403 `permission_error`** means that the operation is not allowed for the credential in use.
- **404 `not_found_error`** means that the endpoint is unknown, or that the model is not found or not available to the organization.
- **413 `request_too_large`** means that the request exceeds the size limits.

The 404 line needs care, because a correctly spelled model ID can still produce it when the organization cannot use that model. In all four cases the cause has to be fixed before the tool sends the request again.